Law school clinic students turn over every semester, and the incoming student needs to know what has already passed between the clinic and each client. In Anthropic's legal-clinic plugin, the handoff memos from `/semester-handoff` include a communications-history section for this. The memos fill it case by case, drawing on a one-paragraph digest of each case's contact log. That digest is the output of the `--summary` flag of `/client-comms-log`, a skill in the claude-for-legal GitHub repository.